Asking Claude to map where an organization keeps its information is the starting point Anthropic recommends, since the remaining skills build on that map. A nonprofit on a Claude Team or Enterprise plan does not have to install or pay extra for those skills, because they arrive automatically at no additional cost. They belong to the Claude for Nonprofits plugin, which Anthropic announced on October 26, 2026.